**Four mistaken beliefs about following a Claude Managed Agents session from TypeScript**

The calls discussed here live under `client.beta.sessions.events` in `@anthropic-ai/sdk`. A session's events reach the client over a server-sent events (SSE) stream.

*"When the stream closes, the agent has finished."* A stream can fail with an error, and it can also end quietly, with no error at all, while the turn is still in progress. Only a status event ends a turn: either `session.status_terminated`, or `session.status_idle` with a `stop_reason.type` that is anything except `requires_action`. Until the client has read one of those, it opens the stream again.

*"Idle means done."* One kind of idle event means the opposite. When `session.status_idle` arrives with `stop_reason.type` equal to `requires_action`, the session is waiting for the client to respond. A handler that exits on every idle event walks away from a session that needs it, so the check looks like this, where `loop` is the label on the surrounding `for await` statement:

```typescript
case "session.status_idle":
  if (event.stop_reason.type !== "requires_action") break loop;
  break;
```

*"The tool runner handles the whole session."* The session tool runner, created with `client.beta.sessions.events.toolRunner(session.id, { tools, maxIdleMs })`, executes the custom tool calls that are allowed, returns their results to the session and reconnects without help. Its job stops there. It sends no `user.tool_confirmation` events and shows none of the agent's messages. A streaming loop written by the developer runs beside it to send the `user.message`, print output and decide on paused calls.

*"Any installed SDK version will do."* An older release of the runner can execute a call that was denied. Projects that use the runner should be on the latest `@anthropic-ai/sdk`.